Pasted into the team chat of a dog-grooming scheduler is an error nobody recognizes. It appeared when an engineer tried to connect the company's own encryption key to a Claude workspace:

```text
CMEK keys can only be attached to workspaces in this organization that have inference data retention enabled.
```

CMEK stands for customer-managed encryption key. A colleague suggests checking the key's permissions, but this wording concerns the workspace. It means the organization uses legacy zero data retention (Legacy ZDR) and the chosen workspace doesn't retain data, which a CMEK key requires.

The fix is a workspace setting. The engineer switches that workspace to **Standard data retention** and then attaches the key again.